The Outside Business Activity Request Form is a Claude-powered workflow at Anthropic that expedites conflict-of-interest (COI) review. It serves Anthropic employees who want to consult or join a nonprofit board. According to Anthropic, its employment lawyers were previously spending significant time on routine COI form reviews, and this workflow takes the routine cases off their plate.